**Health, disability and immigration details: when nonprofit staff leave them out of Claude**

Three kinds of client detail stay out of a nonprofit's Claude conversations as a rule: health information, disability information and immigration status. Immigration status is on the list because Claude Academy's nonprofit guidance says to handle it like health details. There is one exception, and it depends on the organization's setup. If the nonprofit has the HIPAA-ready version of Claude, the instruction to omit these details no longer applies automatically. That version exists only on Claude Enterprise plans and can't be had on Team.